**`extract_json`**

`extract_json` is a Python helper from the Claude Cookbook "JSON mode" recipe (March 3, 2024) that pulls one JSON object out of a Claude response containing other text. It finds the first "{" with `index`, finds the last "}" with `rfind`, and parses that slice, closing brace included. Very long, complicated prompts with multiple JSON outputs can defeat this kind of string search, and tags suit them better.

```python
import json

def extract_json(response):
    json_start = response.index("{")
    json_end = response.rfind("}")
    return json.loads(response[json_start : json_end + 1])
```